Some life sciences processes span several stages and combine analyses, assessments, and the generation of documents or forms. Carrying such a process from beginning to end with minimal supervision, while keeping strict regulatory compliance, is the function that Anthropic's customer case study assigns to one category of Claude-based agent from Bluenote. The name for that category is multi-step workflow agents.